Claude Code builds an artifact, an interactive page published to claude.ai, from whatever the session can reach, including the codebase and data from connected tools. When a dashboard or timeline needs data that comes from a tool, Claude has to be able to pull it in during the build. Connecting MCP servers to Claude Code provides that access. Artifacts require a Pro, Max, Ultra, Team, or Enterprise plan.